# How to fill a PDF that has fillable fields with the research-agent pdf skill

These steps come from FORMS.md in the pdf skill of the research-agent demo (repository anthropics/claude-agent-sdk-demos). They apply once the PDF is known to have fillable form fields. Run each script from the directory containing FORMS.md.

**1. List the fields.**

```
python scripts/extract_form_field_info.py <input.pdf> <field_info.json>
```

The output is a JSON list. A basic entry holds a unique `field_id`, a `page` number counted from 1, a `rect` bounding box, and a `type`, which is "text", "checkbox", "radio_group" or "choice".

**2. Render the pages.**

```
python scripts/convert_pdf_to_images.py <file.pdf> <output_directory>
```

This writes one PNG image for each page. Analyze the images to work out the purpose of each form field. The same script also serves the workflow for forms without fillable fields.

**3. Write `field_values.json`.** Give each field an entry with four keys: `field_id`, `description`, `page` and `value`. The `field_id` must match the ID that `extract_form_field_info.py` reported, and `page` must match the page recorded in field_info.json. A checkbox is checked by setting `value` to its `checked_value`, such as "/On". A radio group takes one of the `value` entries in its `radio_options` list.

**4. Produce the filled PDF.**

```
python scripts/fill_fillable_fields.py <input pdf> <field_values.json> <output pdf>
```

The script also verifies that the field IDs and values supplied are valid. When it prints error messages, correct the affected fields and run it again.